**Is `confirm` only invoked for the risky browser actions?**

*I assumed the approval callback on Claude's SDK browser toolset fires just for `javascript_exec` and `file_upload`, since those are the members that require it. Mine is also getting clicks and navigation.*

That's the expected behavior. Once a browser toolset (beta, in Anthropic's Python and TypeScript SDKs) has a `confirm` callable, the SDK invokes it ahead of every call that is about to run, whichever member Claude chose. A member is a single browser action, such as `left_click`, `type` or `navigate`.

Filtering is up to your function: look at the member name on the context object, approve the ones you don't want to gate, and ask a person about the others. If you construct the toolset with no `confirm` callable, no approval is requested for anything.